**`Error: Workspace not trusted.` variants from `claude rc` caused by terminal size**

Two variants of the `Error: Workspace not trusted.` message come from `claude rc`, the alias of `claude remote-control` that starts Claude Code's Remote Control server mode. They appear in an untrusted directory when the terminal is too small to show what trusting the directory turns on, or when the terminal didn't report its size. Enlarge the window or move to a normal terminal window, then run `claude rc` again.